# How to Stay in Control of a Large Change in Claude Code

A change that spans many files is easier to supervise when you see the approach first and stay involved afterward. Claude Code supports both through its permission modes, which govern what Claude may do without asking, and through the input it accepts while working.

**1. Begin in Plan mode.** In this permission mode Claude investigates by reading files and running shell commands, but it makes no edits to your source files. Its output is a plan of action, compiled before any work begins.

**2. State the goal.** For example:

```
Plan how to rename the "customer" module to "account" across this project.
```

**3. Read the plan and fill the gaps.** If Claude overlooked a directory or misunderstood a naming rule, tell it.

**4. Keep steering during the work.** Claude Code runs an agentic loop of gathering context, taking action and verifying results, and you do not have to wait for it to end. Adding context, interrupting and redirecting the model are available throughout the loop.

**5. Set permissions deliberately.** The settings file is where permission behavior is configured. Think carefully before skipping permissions: once Claude Code can run commands with free rein, an error may be harder to spot before it takes effect.